**Keycloak verifies the signature, so isn't a Managed Agents grant already fully checked?**

*Our self-hosted Claude Managed Agents deployment signs workload authorization grants. I planned to trust them in Keycloak and trim the setup steps that look redundant.*

Don't trim any. Keycloak, the open-source identity and access management server, can run as the authorization server and accept these grants, but it leaves three values unchecked: `typ`, `agent_id`, and `resource`. The setup replaces each check. A required `platform` claim stands in for `typ`, one Keycloak user per agent and subagent stands in for `agent_id`, and a realm dedicated to one deployment and one MCP server with one tenant stands in for `resource`. Complete every step, and leave each Keycloak default alone unless a step changes it.